AI Fluency for Scientists (beta) is a course on Claude Academy. It is a structured program that teaches scientists how to approach their work in an AI-fluent way. The course, labeled beta, consists of 40 lessons and takes about 3 hours in total. Finishing it earns no completion badge.